**"It finishes, so why change anything?"**

An engineering manager, Dana, reviews a document-analysis agent built on the Claude API. It has never been cut off, so she sees no reason to manage its context.

Finishing hides two problems. An agent that keeps its whole history can complete a task when the context window is large enough, but every turn pays to process the full accumulated context. On a smaller window, the same run would stop mid-task. In the Claude Cookbook context engineering tutorial (March 20, 2026), the unmanaged research agent completed its task, yet it climbed to 335,279 tokens.

The fitting feature is compaction, which swaps older turns for a model-written summary at a token threshold. Dana's team adds the beta flag `compact-2026-01-12` and a `compact_20260112` edit in `context_management`, with an `input_tokens` trigger of at least 50K. The price is fidelity: summaries usually lose obscure specifics such as single table cells.